# Worked example: one slow test run through a Claude async tool loop

This trace follows Anthropic's Python example for async tools on the Claude Messages API, running `claude-opus-5-6`. The loop offers a slow tool (`run_tests`, a stand-in that sleeps for 10 seconds), a quick tool (`list_packages`), and the `wait` tool. The user asks: "Run the tests of the api package and tell me what failed." The sequence is one possible run.

**Response 1 calls `run_tests`.** The loop starts the tests in the background and immediately returns a result with `"status": "running"`.

**Response 2 calls `list_packages`.** The tests are unfinished, but the loop returns the final result `"api, web"` without delay. Had the tests finished by then, their *late result* (the final outcome of a background call) would have gone in this same `user` message, after the `list_packages` result.

**Response 3 calls only `wait`.** A call is running, so the loop leaves the wait call unanswered until the tests finish or the time limit passes. The tests finish first, and one message carries both results. Here, `wait_id` and `tests_id` are the two calls' IDs:

```python
{
    "role": "user",
    "content": [
        {"type": "tool_result", "tool_use_id": wait_id, "content": "A result arrived."},
        {
            "type": "tool_result",
            "tool_use_id": tests_id,
            "content": "api: 227 passed, 1 failed (test_login)",
        },
    ],
}
```

If the limit had passed with the tests still running, the answer would read "No news. The wait ended after {held_seconds} seconds.", with the seconds held filled in. With nothing ready and nothing running, it would read "No call is running."

**Response 4 reports the failure and ends the turn.** No call is running, so the loop ends.

**Variant.** Suppose response 3 ends the turn instead of calling `wait`. The loop stores it, waits at most 1800 seconds (`MAX_IDLE_SECONDS`) for the tests, and sends the late result. If nothing finishes within those 30 minutes, the loop ends.